**How to add a stateful component to the email-agent demo: the first three steps**

A custom stateful UI component in the email-agent demo (anthropics/claude-agent-sdk-demos) is built in four steps: write a UI state template, write a React component, register that component in `ComponentRegistry.ts`, and write an action that updates the state. This guide walks through the first three in TypeScript.

**1. Define the data.** A UI state template describes a data structure and its starting value. Place it in `agent/custom_scripts/ui-states/` and export a `config` with `id`, `name`, `description` and `initialState`.

```typescript
// agent/custom_scripts/ui-states/my-state.ts
import type { UIStateTemplate } from '../types';

export interface MyState {
  items: Array<{ id: string; name: string }>;
  count: number;
}

export const config: UIStateTemplate<MyState> = {
  id: 'my_state',
  name: 'My State',
  description: 'Description of what this state represents',
  initialState: { items: [], count: 0 }
};
```

**2. Draw the data.** Custom components belong in `client/components/custom/`. The props type `ComponentProps` comes from `'./ComponentRegistry'` and supplies `state` and `onAction`.

```typescript
// client/components/custom/MyComponent.tsx
import React from 'react';
import type { ComponentProps } from './ComponentRegistry';

interface MyState {
  items: Array<{ id: string; name: string }>;
  count: number;
}

export const MyComponent: React.FC<ComponentProps<MyState>> = ({ state, onAction }) => {
  return (
    <div>
      <div>Count: {state.count}</div>
      {state.items.map(item => (
        <div key={item.id}>{item.name}</div>
      ))}
    </div>
  );
};
```

**3. Register the component.** Import it into the registry file and add it to the `componentRegistry` object under a string key.

```typescript
// client/components/custom/ComponentRegistry.ts
import { MyComponent } from './MyComponent';

const componentRegistry = {
  'my_component': MyComponent,
  'task_board': TaskBoard,
  // ... other components
};
```

The remaining step is the action, which changes the state identified as `'my_state'`.